API version `2026-10-21` of the Claude API is first used by version 1.0.0 of the Anthropic TypeScript SDK (`@anthropic-ai/sdk`). All Claude API requests carry an API version, and this SDK ties that version to its own major version number: requests use whichever API version was current at the release of the installed major version. Adopting a newer API version therefore means upgrading the SDK to a new major release.